**Don't write out the tab list yourself**

Claude asks which tabs are open, and formatting them as a text list seems natural. The Claude API instead builds that output from structured data, and it returns `invalid_request_error` unless the successful result's `content` is one `browser_state` block and nothing more. The rule covers opening, switching, closing, and listing tabs in the browser use tool (`browser_toolset_20260801`): `new_tab`, `switch_tab`, `close_tab`, and `list_tabs`. Opening has a further condition, a single `tab_opened` entry for the tab marked active.